**Python example: telling an agent the user's timezone mid-session**

*My app learns the user's timezone after the Managed Agents session already exists. What code passes it along as system-level context instead of as something the user typed?*

Call `client.beta.sessions.events.send` with the session ID and an event whose `type` is `system.message`:

```python
client.beta.sessions.events.send(
    session.id,
    events=[
        {
            "type": "system.message",
            "content": [
                {
                    "type": "text",
                    "text": "The user's current timezone is America/New_York.",
                },
            ],
        },
    ],
)
```

This is the same Python SDK method that sends `user.message` events in Claude Managed Agents (beta). The `content` list holds 1–1,000 text items, and the context applies to the accompanying turn and all subsequent turns.

The agent's primary model has to support mid-conversation system injection. A standalone send like this one is also rejected while the session is idle with a `requires_action` stop reason, until the pending tool events are resolved.